**Q: It's convenient to keep `expected.json` next to the task files. Can't I just instruct my Claude API agent to leave that file alone during the eval?**

An instruction won't protect it. Keeping expected answers from the model under test is a structural matter: the model must have no way to reach them, and a line such as "don't look" in a prompt offers no defence. Move `expected.json` out of the agent's sandbox so that only the grader, the code that scores the result, can read it. Then check the other places answers can be reached from: a checked-out repo, leftover commit history, a grader prompt visible to the model, and the open web if the agent has search.